`extractFromBunfs()` is a TypeScript Agent SDK function imported from `@anthropic-ai/claude-agent-sdk/extract`. In an executable compiled with `bun build --compile`, it copies the embedded Claude Code binary out of the virtual filesystem into a per-user temp directory and returns the real path. Outside a compiled executable it returns its input path unchanged, so the same code runs in development without modification.

```typescript
import binPath from "@anthropic-ai/claude-agent-sdk-darwin-arm64/claude" with { type: "file" };
import { extractFromBunfs } from "@anthropic-ai/claude-agent-sdk/extract";

const cliPath = extractFromBunfs(binPath);
```